**Customer-held storage for EFS, in order of events**

Customer-held storage is an arrangement in Enterprise Frontier Safeguards (EFS) on Claude Platform for organizations that serve customers of their own. The bucket belongs to the customer and lives in Amazon S3 or Google Cloud Storage. Your organization registers that bucket. The customer creates it, along with any key. Afterward, your organization links a workspace to the customer. The customer's part happens in their cloud, while registration and the workspace link stay with you.